The tres-rollup-rules skill, from the TRES Finance plugin for Claude Code, treats overlap between rollup rules as a soft concern. Two rules on the same wallet, asset key, platform and direction with non-disjoint filters can claim the same sub-transactions. According to the skill this is not fatal, because the engine processes rules deterministically by id (primary key), so a shared sub-transaction always goes to the same rule. The skill prefers non-overlapping rules, but it notes overlap in the report, adjusts only if the user prefers cleaner separation, and never drops a candidate on overlap alone.